**Claude Code refused my request and complained about an invalid header value. Did anything actually go out to the API?**

No, nothing was sent. Claude Code looked at a value it was about to place in an HTTP request header, found a character that headers can't carry, and stopped the request first. Three kinds of character trigger this: a line break, a NUL byte, or any character above `U+00FF`. Curly quotes and zero-width spaces belong to that last group. The message names the environment variable or setting that holds the bad value, so you know which one to fix. This check runs for requests to the Claude API directly or through an LLM gateway, and not for third-party cloud providers such as Amazon Bedrock.